**Which license covers a contribution to MCP**

The kind of material a person submits to the Model Context Protocol (MCP) project determines its license. A change to SDK code and a fix to the protocol specification fall in the same group, and both are licensed under Apache-2.0. Documentation of any other kind is treated separately, and a contribution to it is licensed under CC-BY-4.0.